Should a lead agent be able to make up its own helpers, or only call on the ones the team has already built? Farah, who runs a QA automation group, prefers the second. In Claude Managed Agents, a `multiagent` field of `type: "multiagent_20261001"` has a `subagents` member that decides whether the agent can spawn session threads at all.

When it is enabled, `inline_agents` says whether the agent can define inline agents, which are not saved, as it spawns threads. `predefined_agents` lists saved agents that it can spawn, each resolved to a specific version. Farah checks the agent returned by `POST /v1/agents` (beta, `anthropic-beta: managed-agents-2026-04-01`) for this shape:

```json
"subagents": {
  "type": "enabled",
  "inline_agents": {"type": "disabled"},
  "predefined_agents": [{"type": "agent", "id": "<agent id>", "version": 2}]
}
```

With `{"type": "disabled"}` as the whole value, the agent cannot spawn session threads.